Kenji leads a product team with strict habits: meeting notes follow a house format, customer emails follow a company template, and every Linear task follows team conventions. Claude's general knowledge cannot include these internal rules, so teammates explain them again in each chat.

Custom skills are the fit. A skill is a folder of instructions, scripts, and resources that Claude loads when relevant, and a custom skill is one that a user or an organization creates for a specialized workflow or a domain-specific task.

Kenji's team could build custom skills that structure meeting notes in the company format, generate communications from the email templates, and create tasks in JIRA, Asana, or Linear by team conventions. Other possible uses include applying brand style guidelines to documents and presentations, running company-specific data analysis workflows, and automating personal workflows. Skills require code execution to be enabled.